An estimator unable to trace one extracted number back to its origin will work out every number again, which wipes out the benefit of the extraction. To avoid that, each value taken from a request for quotation is tagged with its file and page, letting the estimator check it without going back through the whole package. Claude for Manufacturing's customer-inquiry-intake skill enforces this through `field_sources`, which is required and which the consumer blocks on.